**`"allow"` on `sharepoint_upload_file` or `sharepoint_update_file`**

An `"allow"` for `sharepoint_upload_file` or `sharepoint_update_file` in `toolPolicy`, the per-tool approval settings of the local Microsoft 365 connector's entry, removes the prompt when Claude saves a device file in the Claude tab. In Claude Desktop 19.9903.0 or later, Claude can give either tool a file's path, and the app sends that file's content to SharePoint or OneDrive. With the `"allow"` in place, Claude can therefore replace a shared file with content that Claude hasn't read, and the user isn't asked.